An approval prompt that appears when Claude Desktop reconnects to a Linux or macOS host, after the device slept or the SSH link dropped, can come from a tool call that was left waiting in an SSH remote session. Such a call can wait as long as a week (10 minutes in versions earlier than Claude Desktop 6.6395.0) before failing, and quitting and reopening the app meanwhile gets it refused. These rules cover tools, `Bash` for example, that `builtinToolPolicy` sets to `ask` by bare name.